Semantic versioning (SemVer) is a general guide for Anthropic Java SDK release numbers, not an absolute promise. Two categories of backward-incompatible change may be published in a minor version. The first covers library internals that are technically public but were never intended or documented for external use. The second covers changes that are not expected to affect the vast majority of users in practice. A minor version number on `com.anthropic:anthropic-java` therefore does not guarantee full backward compatibility.